Testers of a pet grooming booking assistant see odd things in the chat window: the internal instructions appear at the top, and raw data structures show up after Claude looks something up. The developer has been printing every stored message.

Anthropic's customer support example, a Python Streamlit app, filters the history in two ways:

```python
for message in st.session_state.messages[2:]:
    if isinstance(message["content"], str):
        with st.chat_message(message["role"]):
            st.markdown(message["content"])
```

The `[2:]` slice drops the two messages that the app seeds at the start, namely the task instructions and the assistant's "Understood". The `isinstance` check hides tool use, the mechanism by which Claude asks the application to run a function. The example stores those exchanges as content blocks, while ordinary user and assistant turns are plain strings. Only the strings are drawn, each under its own role.